What does Anthropic still receive or hold once a Claude Managed Agents agent runs its tools on your infrastructure? It receives the inputs and outputs of tool calls, and it holds both the agent's skills and whatever any attached memory stores contain. Your sandbox gets copies of the skills and memory contents for the session, and edits made to memory are synced back. These three data flows belong to every environment created with `config.type: "self_hosted"`, the self-hosted sandbox.